**Where do I find out which libraries my Skill's scripts can use?**

*Claude API. I'd rather check before writing the code than discover a missing import afterward.*

Look at the code execution tool documentation, which lists the available packages. On the Claude API, Agent Skills run in the code execution tool's container, and they are limited to the dependencies that come pre-installed and pre-configured there. Installing a new package while the Skill executes is not possible, so a library that is missing from the list can't be added by an install step in `SKILL.md` or in a bundled script. Write your scripts against the listed packages only. Claude Code follows a different rule: Skills there may install packages, and they should do so locally, since global installation is discouraged.